A backend engineer at a freight broker wants his Claude agents to know how long a quote request has been open. He relies on prompt caching and assumes he needs some extra service to tell the agents the time.

The Messages API is enough. The Claude Cookbook recipe "Multi-agent teams under latency pressure and budgets" (Python) starts one clock for the whole team when the task starts. Before every API call for any agent, it appends a short line such as `[elapsed 252s]` to the end of the newest user message. On the first turn that message is the task prompt, and afterward it is the tool results. Every agent sees the same running clock, and prompt caching is not broken. A first turn, with the clock set to pretend 192 seconds have passed, looks like this:

```python
[{'role': 'user',
  'content': [{'type': 'text',
    'text': 'Find the best settings for our process.'},
   {'type': 'text', 'text': '[elapsed 192s]'}]}]
```